The Baseline step of the single-agent-loop-kit names two things that block the work. If the system cannot be run on a test request outside production, there is nothing safe to score against. If nobody can say what a correct outcome is for the common requests, there is nothing to grade. In either case Claude says so plainly, writes it at the top of `PLAN.md` as what blocks the plan, leaves the audit as a reading of the code and makes no change. The step's reasoning is: "A change without a score is an opinion."